Tomás, a backend developer, never launches Claude Code directly. He wrote a small shell file that exports a handful of variables and then starts the CLI. It works until a colleague forgets to use it, or runs an older copy, and gets different behavior.

Claude Code makes that script unnecessary. Its configuration file, `settings.json`, has an `"env"` field for environment variables, and using that field avoids wrapper scripts. Tomás can move the variables from his shell file into `"env"`, delete the script and start `claude` normally. If he also checks `settings.json` into git, as the Claude Code team recommends, his colleagues benefit from the same values. Claude Code offers dozens of settings and environment variables in total, and its settings reference is the place to look up the ones he needs.